While debugging a travel-planning chat that runs on Claude Opus 5.6, Sofia notices that replies from the Claude API include a piece with no visible words in it. She assumes something failed and drafts a cleanup step that drops blank pieces.

Nothing failed. A reply arrives in pieces called blocks, and the blank-looking ones are thinking blocks, which hold Claude's thinking before the answer. With Claude Opus 5.6, thinking blocks look empty by default, but they still contain the full thinking in encrypted form.

Sofia should delete her cleanup step. Her app should save these blocks in the conversation's message list exactly as Claude sent them, because Claude can build on that thinking when the app sends them back with the next message. Travelers never need to see them: the interface shows only the text blocks, which contain the answer.